**Briefing: the 21 tools in the Runway Dev plugin**

Runway Dev, a plugin in the Claude marketplace, is aimed at developers who are integrating generative media into apps, products, tools and pipelines. Its listing names 21 tools, which can be sorted into four groups by the resource named in each tool.

*Model Routers (five tools).* The plugin lets a coding agent manage Model Router configurations, and five tool names refer to them: `create_model_router`, `get_model_router`, `list_model_routers`, `update_model_router` and `delete_model_router`.

*Avatars (four tools).* The avatar tools are `get_avatar`, `list_avatars`, `update_avatar` and `delete_avatar`. No tool for creating an avatar appears among the listed names.

*Avatar knowledge documents (five tools).* This group has the same five verbs as the Model Router group: `create_avatar_knowledge_document`, `get_avatar_knowledge_document`, `list_avatar_knowledge_documents`, `update_avatar_knowledge_document` and `delete_avatar_knowledge_document`.

*Everything else (seven tools).* Two tools list resources, `list_models` and `list_projects`. Two concern tasks, `get_task` and `get_task_routing`. The remaining three are `get_credit_balance`, `get_workflows_setup_guide` and `whoami`.

Every tool name except `whoami` begins with one of five verbs: create, get, list, update or delete. Three tools delete something (a Model Router, an avatar or an avatar knowledge document), three update those same resources, and two create (a Model Router or an avatar knowledge document). The other thirteen are the get and list tools together with `whoami`.